One added line extends the renewal risk audit prompt in Claude Cowork, which scores renewing accounts red, yellow, or green:

```
for every red, suggest the next action and who runs it
```

With this instruction, Cowork proposes a next step and a person to run it for each account scored red. The audit then doubles as the save plan for the at-risk renewals.